A literary agent's developer has a script that asks an AI subagent to assess each incoming book pitch. He never specified a model, and now he wants to know which one is answering and how to pick another.

The script is a listener, an event-driven TypeScript file in the email-agent demo of Anthropic's claude-agent-sdk-demos repository, and it calls `context.callAgent`, which sends a prompt to a subagent and returns a structured response. Its `SubagentOptions` include an optional `model` field accepting `"opus"`, `"sonnet"` or `"haiku"`. When the field is omitted, it defaults to haiku for speed, so that is what his calls have used. To switch, he adds one line:

```typescript
const pitch = await context.callAgent<{ genre: string }>({
  prompt: `Name the genre of this pitch:\n\n${email.body}`,
  schema: {
    type: "object",
    properties: { genre: { type: "string" } }
  },
  model: "sonnet"
});
```

The choice is made per call.